Can code that already sends Messages API requests also work with Claude Managed Agents or the Admin API without switching tools? If it uses one of Anthropic's official client SDKs, it can for Managed Agents, which the SDKs cover. For the Admin API the answer is qualified, because the client SDKs cover most of it and not all of it. A developer should not assume that every part of the Admin API is reachable through a client SDK.